Luis, an administrator at a school district, keeps a text file of outside tools he does not want to be asked about again. He would like his Rust tool to record, check and lift those entries instead.

Connector request blocks are the fitting resource in the Anthropic Rust SDK, at the beta path `client.beta().organization().connector_request_blocks()`. Three methods share the path `/v1/organizations/connector_request_blocks/{directory_connector_id}`:

- `set(ConnectorRequestBlockSetParams)` sends `POST` and returns `BetaConnectorRequestBlock`.
- `retrieve(ConnectorRequestBlockRetrieveParams)` sends `GET` and returns `BetaConnectorRequestBlock`.
- `delete(ConnectorRequestBlockDeleteParams)` sends `DELETE` and returns `BetaDeletedConnectorRequestBlock`.

To see the blocks together, `list(ConnectorRequestBlockListParams)` sends `GET /v1/organizations/connector_request_blocks` and returns `Page<BetaConnectorRequestBlock>`. The writing method is called `set`; the resource has no `create` or `update`.

```rust
// params: ConnectorRequestBlockSetParams
client.beta().organization().connector_request_blocks().set(params).await
```